**Titles are only a sentence long. Does switching to `display: "titles"` cut my Claude thinking bill?**

You shouldn't count on the short output to set the price. With thinking titles, you pay for the full thinking tokens, however little text reaches your interface. Titles are a beta display option on the Claude Messages API: a streamed request with `thinking.display` set to `"titles"` and the `thinking-display-titles-2026-12-01` header receives brief status lines in place of the thinking summary.

The length of those lines therefore isn't a guide to cost. Budget for the whole of Claude's thinking, and choose titles because you want users to see a status line during long reasoning.